`example.com/*/articles` and `example.com/*` are valid entries for `allowed_domains` or `blocked_domains`, the domain filters on Claude's web tools, because their wildcard sits in the path after the domain. `ex*.com` is invalid, since `*` may never be part of the domain itself. The Claude API checks formats at request time and rejects an invalid one with a 400 `invalid_request_error`.